An organization that wants Claude Code to have `--dangerously-skip-permissions` disabled and plugin marketplaces blocked, without the further restrictions on hooks, permission rules, web tools or the Bash tool found in other samples, has a matching example in the anthropics/claude-code GitHub repository. Those two restrictions are the ones applied by `settings-lax.json` in `examples/settings`. The README there cautions that such community-maintained examples may be unsupported or incorrect, and users are responsible for their own configuration.